**Q: This is driving me a bit mad. The chart in Search Console shows one total, my API pull shows another, and the CSV I exported adds up to a third. Is there a Claude skill that helps sort this out?**

The skill meant for this is `gsc-api-completeness-reconciliation`, and the listing's guidance for it is short: "Use when counts disagree." It comes in the GSC (Search Console) Optimizer - Automations.app plugin in the Claude marketplace. The skill reconciles four views of Google Search Console data: chart totals, aggregate API requests, dimensional rows and CSV exports. Its description says it does so without confusing privacy omissions, row caps, aggregation or sampling, so those four are kept apart during the comparison.